# How `validate-commit.sh` Works in the Example `code-quality` Plugin

Anthropic's plugin-dev plugin, in the GitHub repository anthropics/claude-plugins-official, contains a plugin-structure skill whose standard example is a Claude Code plugin named `code-quality`. One file in that example is a bash script, `hooks/scripts/validate-commit.sh`, which validates code quality before task completion. The plugin's `hooks/hooks.json` runs it as a `Stop` hook command, using `${CLAUDE_PLUGIN_ROOT}` as a portable path reference:

```json
"command": "bash ${CLAUDE_PLUGIN_ROOT}/hooks/scripts/validate-commit.sh"
```

After `set -e`, the script makes two early checks. The first asks whether anything is uncommitted. When `git status -s` returns nothing, the script reports that there are no changes to validate and exits 0.

```bash
if [[ -z $(git status -s) ]]; then
  echo '{"systemMessage": "No changes to validate. Task complete."}'
  exit 0
fi

CHANGED_FILES=$(git diff --name-only --cached | grep -E '\.(js|ts|py)$' || true)
```

The second check builds the list of files to lint. Because of `--cached`, only staged files count, and the `grep` pattern keeps only JavaScript, TypeScript and Python files. An empty list produces `{"systemMessage": "No code files changed. Validation passed."}` and exit code 0.

Each remaining file passes through a `case` statement inside a loop. Files ending in `.js` or `.ts` are checked with `npx eslint "$file" --quiet`, and `.py` files with `python -m pylint "$file" --errors-only`. Whenever a file's linter fails, the `ISSUES` counter goes up by one.

The counter decides the outcome. Above 0, the script prints a JSON `systemMessage` reading "Found $ISSUES code quality issues. Please fix before completing." and exits 1. At 0, it prints `{"systemMessage": "Code quality checks passed. Ready to commit."}` and exits 0.